**The feed shows External Storage detached from one of our workspaces, but my colleague swears she never clicked any "detach" option. How could that be logged?**

A `platform_workspace_external_storage_detached` activity in the Claude Compliance API feed (`GET /v1/compliance/activities`) has more than one possible cause. It is recorded when a workspace update clears the workspace's storage, when an update changes the storage to something else, or when the workspace is archived. So a switch of storage or an archived workspace produces the same event type. The record carries `external_storage_id`, the tagged ID of the External Storage that was detached, and `workspace_id`. Check the `actor` on the record to see who acted, and look for a `platform_workspace_archived` activity for that workspace if you suspect archiving.